More hires in 12 months, a longer runway, a long-term presence, scale that makes an entity more efficient, a wish for a direct employer relationship and higher IP sensitivity (where entity ownership is cleaner) all point toward setting up a legal entity. Fewer hires, a short runway to the first hire, a market test, an acceptable markup, low control needs and lower IP sensitivity point toward an employer of record (EOR), which handles local HR. That six-factor trade-off comes from the `international-expansion` skill in the employment-legal plugin of Anthropic's claude-for-legal repository.